**Twins and siblings in anthropic-sdk-python**

Twins, in the Anthropic Python SDK's CLAUDE.md, are the sync and async versions of the same code, and a fix to one goes to the other. The rule extends to stable and beta pairs: `lib/streaming/_messages.py` with `_beta_messages.py`, and `resources/messages/` with `resources/beta/messages/`. The `create` method has siblings too. Behaviour added to `create`, such as the `DEPRECATED_MODELS` warning, also goes on `stream`, `parse` and `tool_runner`.